To test available AI models, one software company has contractors use them on real-world code tasks, and it does so regularly. This is the practice at Augment Code, as described in an Anthropic customer case study. According to that account, Claude performed well consistently under the method. Augment chose Claude on Google Cloud, and the Claude model its co-founder Scott Dietzen named was Sonnet.